Suppose you vetted a local Model Context Protocol (MCP) server's publisher, pinned its version, and a compromised package still reached your machine. What limits the damage at that point is how much the running process can see. If it sees an empty directory instead of your SSH keys, the failed provenance check costs far less. The control that produces this outcome is process isolation, and among the defenses available for MCP servers run on your own machine, it has more leverage than any other single one.